If yesterday's stored checkpoint recorded 300 entries and today's reports 299, verification must fail. If today's also reports 300, the run passes this step only when both root hashes are identical; a different hash at the same size is a failure too. These rules belong to the append-only check on Anthropic's Access Transparency transparency log, which is in beta and served by the Compliance API. A checkpoint here is the signed statement committing to all entries through a Merkle tree hash.